`plant_setup.py render` is the command in the Claude for Manufacturing plugin that rebuilds the readable view on a plant's two private pages, `Plant setup: <company>` and `Plant rates: <company>`. Each page carries its Markdown file byte for byte alongside that view. The files themselves, the plant setup file and the plant rates file, are authoritative. The view is regenerated by the command and is never edited by hand.